**Q: I assumed Claude Code's GitHub analytics and metrics logging were reported as one "analytics" setting. Is there a single identifier for them?**

There isn't; each has its own update type. Within a `ClaudeOrganizationSettingsUpdated` activity returned by the Compliance API's `GET /v1/compliance/activities`, the `updates` array uses `"claude_code_github_analytics_enabled"` for the Claude Code GitHub analytics setting and `"claude_code_metrics_logging_enabled"` for the Claude Code metrics logging setting.

```json
{
  "type": "claude_code_github_analytics_enabled",
  "previous_value": null,
  "current_value": true
}
```

The metrics logging object looks the same apart from `type`. For both settings, `current_value` and `previous_value` are optional and hold a boolean or null. The identifier spells GitHub as one lowercase word, `github`, with no underscore inside it.